Feedback from volunteers at a family-history society has become the scoring list for their Claude-based research assistant, almost word for word. One line bans a particular crowd-edited ancestry site. Two others read "links to trustworthy records" and "avoids unreliable references."

The build-eval workflow for Claude-powered apps shapes such a list, the eval's rubric, in two ways. First, each criterion is generalized to the principle behind the complaint. A remark like "it shouldn't cite Wikipedia" becomes "cites credible sources" instead of a hard-coded domain, and the ancestry-site ban gets the same treatment, so the rule also covers weak sites nobody named. Second, the criteria are checked against each other so that no underlying quality is scored twice. Here all three lines measure source credibility, so the developer merges them into one criterion.